**Q: My Mac users get AADSTS900971 when they try to connect Microsoft 365 in Claude Desktop. I'm new to Entra, so what exactly am I missing?**

Your Microsoft Entra app registration has no redirect URI for macOS brokered sign-in. Brokered sign-in is the path where the Microsoft 365 connector in Claude Desktop (Claude for Government) signs the member in through the operating system's account picker rather than the default browser, and on a Mac it needs its own registered URI. Open the app registration and add this value under the **Mobile and desktop applications** platform:

```
msauth.com.anthropic.claudefordesktop://auth
```

Enter it exactly as shown, and don't put it under the **Web** platform. `AADSTS900971` at sign-in on macOS points to this one missing entry.